**Add configuration**

**Add configuration** is the button that creates a group configuration for Claude Code server-managed settings. It is on claude.ai under **Organization settings > Claude Code > Managed settings**. After clicking it, an Owner or Primary Owner picks the group, chooses a starting point, edits the configuration and saves it. A copy of the organization-wide configuration is the starting point to choose for preserving members' current settings while adjusting a few. Group configurations require an Enterprise plan and aren't available yet when HIPAA is enabled.